# Four misconceptions about the claude-api skill

Each claim below concerns `claude-api`, the open-source Agent Skill that equips Claude with reference material for the Messages API and Claude Managed Agents (beta). Each one is wrong.

**"It exists only inside Claude Code."** The skill is also published in the Anthropic skills repository, for any environment that supports Agent Skills. This command installs it:

```bash
npx skills add https://github.com/anthropics/skills --skill claude-api
```

**"A Rust or C++ project gets nothing from it."** Rust, Swift and C++ are unsupported languages, yet the skill still supplies cURL/raw HTTP examples for them. Python, TypeScript, C#, Go, Java, PHP and Ruby receive the full set: Messages API SDK, tool runner (beta) and Managed Agents (beta). cURL has Messages API and Managed Agents (beta) coverage and no tool runner.

**"Naming just a target model rewrites the whole repository."** When a `/claude-api migrate` request leaves the scope unclear, the skill puts a question to you before touching any file. The choices are the entire working directory, a subdirectory, or a list of files. Managed Agents code gets the same question as Messages API code.

**"A migration only renames the model."** Among its other edits, `/claude-api migrate` performs fallback setup, meaning that it adds code to retry requests that were refused. The retry uses server-side fallback (typically `fallbacks: "default"`), the SDK middleware, or a fallback credit. This step applies when the target is one of these models:

* Claude Fable 5.2, Claude Fable 5.1 or Claude Fable 5
* Claude Opus 5.6, Claude Opus 5.5 or Claude Opus 5
* Claude Sonnet 5.6 or Claude Sonnet 5.5